A busy site reliability engineer can only spare setup time in short blocks between meetings, and wants to know before each step what he is agreeing to. Anthropic's On-Call Kit (GitHub: anthropics/oncall-kit) gives every one of its five setup phases an identical rhythm. Each opens with a four-line briefing covering what happens, how long it takes, what changes, and what the gate will ask. Claude then does the work. The phase ends in a hard stop, where Claude waits for the human's sign-off. The purpose is that nothing rolls into the next phase on momentum. The engineer can read the briefing, decide whether he has time, and know that when the work is finished the next phase won't begin until he approves the output.